**Q: I run a small agency and I'm curious what pushed TRY toward AI in the first place. What problem were they trying to fix?**

Before TRY adopted Claude Enterprise, the Norwegian communications group needed to deliver higher quality work more efficiently. Anthropic's case study describes pressure from two sides. Clients increasingly wanted faster turnaround and more comprehensive deliverables. Inside the company, time-intensive proposal writing, research and routine tasks were consuming the time of TRY's creative talent. There was also a cultural condition on any fix: because TRY has an entrepreneurial culture, it needed a solution that would enhance its creative autonomy rather than constrain it.